Anthropic's Code Modernization Playbook uses financial services to illustrate the constraints of legacy systems. Many banks, it says, continue to rely on massive codebases that process trillions in daily transactions but struggle to support real-time processing. The playbook says these legacy architectures can limit a bank's ability to offer instant payments, real-time fraud detection and personalized services, which digital-native competitors provide as standard features.